Saving money by dividing a task among several models usually fails for a Claude-powered app. Measurements on representative benchmark evals found, in each comparison, that a lone strong model set to the right effort did better than any team arrangement once cost and score were weighed together. The finding should be checked again on the app's own eval. An eval-driven cost search accordingly leaves such teams until the end and gates them behind a task-shape preflight: they are Step 6, multi-model topologies.